Marguerite builds an agent that helps a small publisher track house style decisions. At the moment she copies the agent's notes out by hand after each run and pastes them into the next prompt. She would prefer a folder that the agent can open and update by itself.

A memory store in the Claude API (beta) fits this. It is a named, workspace-scoped container for agent memories. To give an agent access, Marguerite attaches the store to a session through `resources[]`. Attaching it mounts the store as a directory, and the agent can both read from that directory and write to it.

For her project, the style notes go in the store, and each session that needs them gets the store attached via `resources[]`. The agent then works with the notes in the mounted directory.